Claude Sonnet 4.6 can be reached on six platforms. Anthropic's legacy Sonnet model is offered through:

- the Claude API
- Amazon Bedrock (bedrock-runtime)
- Claude Models on Google Cloud (Google managed)
- Claude Models on Google Cloud (Anthropic managed)
- Microsoft Foundry
- Claude Platform on AWS

Google Cloud appears twice because the Google managed and Anthropic managed offerings are listed separately. Amazon Bedrock and Claude Platform on AWS are likewise distinct entries.